**MCPB files in the `mcpServers` manifest key**

The `mcpServers` key in a Claude Code plugin's manifest, `.claude-plugin/plugin.json`, accepts an MCPB file, which is a packaged MCP server. The file's extension is `.mcpb` or the older `.dxt`. The key's value can be a path inside the plugin or an `https://` URL:

```json
{
  "name": "my-plugin",
  "mcpServers": "./servers/db.mcpb"
}
```

The server's name comes from the `name` in the bundle's own manifest.